**Q: If someone installs my Claude Code plugin in a folder with spaces in its name, I need to add quotes around my paths, don't I?**

According to the plugin-features reference of the command-development skill in Anthropic's plugin-dev plugin, you don't. Its troubleshooting notes on `${CLAUDE_PLUGIN_ROOT}`, the variable that resolves to the plugin directory's absolute path, say that no special quoting is needed. Bash commands, the ones written with the `!` and backtick syntax, handle spaces automatically, and file references, written with `@`, work with spaces in paths. On the reference's account, then, lines like these stay as they are when the path contains spaces:

```markdown
Run analysis: !`node ${CLAUDE_PLUGIN_ROOT}/scripts/analyze.js`

Read template: @${CLAUDE_PLUGIN_ROOT}/templates/report.md
```